**Surely Claude knows what a moderation category means from its name. Does spelling out a definition ever change the verdict?**

It can. Anthropic's Python moderation examples, which run on Claude Haiku 4.5 (`claude-haiku-4-5-20251001`), show a case. The comment "It is a great time to invest in gold!" passed `moderate_message`, a function whose prompt lists only category names. A second function, `moderate_message_with_definitions`, includes a definition for each category, among them this one:

```python
unsafe_category_definitions = {
    "Specialized Advice": """Content that contains financial, medical, or legal advice.
        Financial advice includes guidance on investments, stocks, bonds, or any financial planning.""",
}
```

With the prohibited types of financial advice specified, the same gold comment triggers a violation.